**Default of `workflowSizeGuideline` in Claude Code**

`workflowSizeGuideline`, the Claude Code setting for the agent count Claude aims for in dynamic workflows, defaults to `"medium"` (fewer than 10 agents). The exception is a session signed in on a Pro plan with Claude Code v2.1.271 or later, where the default is `"small"` (fewer than 5 agents). Pick `"small"` yourself when you want to bound what a workflow spends. The value is advice sent to Claude, not an enforced cap.

```json
{
  "workflowSizeGuideline": "small"
}
```